Creating a Home Screen widget with Claude, editing it later, and having it fetch an answer from Claude all draw on your plan's usage limits. In this Claude for iOS beta, available on Pro, Max, and Ultra, there is also a daily ceiling: a single widget may ask Claude 30 times per day on each device. When a widget on your iPhone or iPad goes beyond that number, the message it can show is "Daily limit reached."